Working from memory, a junior developer typed a plural word into a Zoom request path while trying to fetch a list of evaluations and then open one of them. A reviewer asked whether the spelling was right. The Zoom plugin's Quality Management reference, in Anthropic's knowledge-work-plugins repository, settles it: both of these Zoom Quality Management API paths use the singular "evaluation".

```
GET /qm/evaluation
GET /qm/evaluation/{evaluationId}
```

The first lists evaluations, and its operation ID, the name that identifies the operation, is `Listevaluations`, with a lowercase "e". The second views an evaluation's detail, with operation ID `EvaluationDetail`; the developer replaces the `{evaluationId}` placeholder with the ID of the evaluation. Both paths follow the base URL `https://api.zoom.us/v2`. The plural form does appear in the neighboring path `/qm/automated_evaluations`, which is a separate operation.